**Q: I'm new to Claude Code plugins. When I run Receipts, I assume it posts my report to a hosted page and gives me a link to share?**

A: No, the Receipts plugin publishes nothing anywhere. It writes two files to your home directory. The first is a markdown version of your Claude Code impact report, meant for pasting into a doc or a review. The second is a self-contained HTML receipt that you can open or attach. The HTML receipt has an **Export CSV** button, and it prints to a clean PDF. Any sharing is something you do yourself, by pasting the markdown or attaching the HTML file.